Better accuracy in picking the right tool comes from stating clearly and specifically what each tool does. With the beta MCP connector in the Messages API, a request can offer many tools from remote Model Context Protocol (MCP) servers to a supported model such as `claude-opus-5-6`. Faced with that many options, the model bases its choice on each tool's name and description.